# Sprint backlog: bringing Security posture events into detection tooling

The platform team wrote these stories for Security posture, the claude.ai page that rates Claude settings against recommended controls and records attestations, which are people's statements about those controls.

**Story 1: Confirm access.** As an integration engineer, I need the Compliance API enabled before any Security posture data can be read.
*Done when:* the Compliance API is enabled and our Compliance Access Key has `read:compliance_activities` or `read:org_audit`, either of which reads the events.

**Story 2: Establish whether collection is already in place.** As a log owner, I want to know what our security information and event management (SIEM) system pulls today.
*Done when:* we have confirmed whether it ingests the whole Activity Feed. If it does, the Security posture changes are already arriving, since they are activities in that feed.

**Story 3: Normalize.** As a detection engineer, I want these events in the schema that our other sources use.
*Done when:* the events are mapped to the Open Cybersecurity Schema Framework (OCSF).

**Story 4: Alert.** As an on-call analyst, I want to hear about risky changes on the page.
*Done when:* alert rules fire from the Security posture events.

**Story 5 (rejected): Answer an alert by filing an attestation automatically.** The Compliance API only reads attestations and cannot create them. The story was replaced with a playbook line: the analyst contacts a person who is allowed to attest, and that person records the attestation on the Security posture page in claude.ai.